**Q: Beyond the model and the name, what else can I configure on an agent through Anthropic's Terraform provider?**

The `anthropic_beta_agent` resource, which manages a Claude Managed Agents agent, has ten optional arguments:

- `system`: the agent's system prompt
- `description`: what the agent does
- `tools`: the tool configurations available to the agent
- `skills`: the skills available to the agent
- `mcp_servers`: the MCP servers that it connects to
- `multiagent`: multiagent orchestration configuration
- `execution_identity`: the execution principal for the agent's runs
- `metadata`: arbitrary key-value pairs
- `betas`: extra values for the `anthropic-beta` header
- `deletion_protection`: whether Terraform refuses to destroy or replace the agent

Only `model` and `name` are required. The Anthropic Terraform provider is in public beta, and breaking changes may require configuration updates.